Tomás maintains a service that handles Zoom meetings, webinars and Video SDK sessions, and he wants to clean up each worker once its stream is over. Zoom sends a stop event when an RTMS stream ends, and the Zoom plugin's RTMS webhooks reference in Anthropic's knowledge-work-plugins repository lists one per product. `meeting.rtms_stopped` and `webinar.rtms_stopped` share a shape: `account_id`, plus an `object` holding `meeting_id` and `rtms_stream_id`. The Video SDK event, `session.rtms_stopped`, has `session_id` where the others have `meeting_id`:

```json
{
  "event": "session.rtms_stopped",
  "payload": {
    "account_id": "account_id",
    "object": {
      "session_id": "session_id",
      "rtms_stream_id": "stream_id"
    }
  }
}
```

All three events carry `rtms_stream_id`, the unique stream identifier, so Tomás can use that field to find the worker that should stop.